Claude Cowork is more powerful when it can work directly with a team's own systems, for example a finance team's system of record during the month-end close. The person using Cowork decides what permissions and access it gets. The feature that provides this link is called a connector, and the place to set one up is Customize → Connectors in Cowork.